To speed up a library catalog assistant, a developer began launching searches before each streamed Claude API response had finished. The trigger is `content_block_stop`, the event that ends each tool call in a stream. The searches are independent and read-only, which is the condition for starting early. The developer wants to know what safeguards the loop needs.

Two checks are required. Before the search starts, the loop validates the parsed input against the tool's schema. After the response ends, the loop reads the stop reason and discards the search result if it is anything other than `tool_use`.

The second check exists because an early start skips the normal rule of checking the stop reason before running a tool. At launch, the loop does not yet know how the response will end, so it holds the result until then.